"Set up Claude for a public Slack channel before it joins" is a beta feature of Claude Tag, announced in the Claude changelog on Oct 20, 2026. The changelog entry gives Slack as the surface, names "IT and admins" as the department, and lists two account types: Team and Enterprise. With it, an admin can configure Claude for a public channel that Claude has not yet joined.